Scattered across a school-cafeteria menu planner are custom transports, connection limits and timeout objects, all written against the `httpx` library before the `anthropic` Python SDK reached 1.0. The lone maintainer has begun a spreadsheet of every occurrence and is guessing at each fix.

Guesswork isn't needed, since two resources cover existing `httpx`-era code that calls the Claude API. The first is the v1 migration guide in the `anthropics/anthropic-sdk-python` GitHub repository, at https://github.com/anthropics/anthropic-sdk-python/blob/main/MIGRATION.md. The second is a command:

```
/claude-api upgrade python
```

The menu planner needs this work because, since 1.0, `anthropic` is built on `httpx2`. Objects from the `httpx` package, including `httpx.Timeout`, `httpx.Client`, transports and limits, are rejected or fail at request time. Where the code still imports the HTTP library directly, the line becomes `import httpx2 as httpx`.